Human Risk Management is the Doppel defense aimed at the targets of social engineering. According to Doppel's Claude Marketplace listing, it hardens the people, AI agents, and workflows that attackers go after. The method the listing gives is converting threats into three things: red-team simulations, training, and risk modeling. Doppel itself is a social engineering defense platform powered by Claude.